A user who wants Claude to handle a certain task their way each time it comes up can teach it the steps, and that is what a skill is for. Someone who wants a set of those skills together with app connections (connectors) suited to their role adds a plugin instead. Both skills and plugins are available for tailoring the new Claude experience, where chat and Claude Cowork share one conversation.